In a multiagent Claude Managed Agents session, a client may enable live previews on the session-level stream and see no incremental text from a busy subagent. Nothing is broken: that stream previews the primary thread alone, and fragments from child threads never reach it. The subagent's text is available as it generates on the subagent's own thread stream. Each open connection needs its own accumulator, the buffer that assembles fragments into running text. This one-thread-per-connection behavior is what it means for previews to be thread-scoped.